**Q: How does Claude track down a brand's Facebook page when it's adding the brand to QuickDesign?**

The QuickDesign skill in the claude-plugins-community repository sets an order for finding the page that `quickdesign spy add` needs. Claude starts with the brand's own homepage, usually the cheapest route. Using `WebFetch` or the `firecrawl-scrape` skill, it looks through the page source or footer for a link like `<a href="https://www.facebook.com/...">` and passes the URL it finds to `spy add`.

If the homepage yields nothing, Claude runs `WebSearch` for "<brand-name> facebook page". It picks a result whose URL has the form `facebook.com/<slug>` and whose title matches the brand. The skill tells it to skip personal pages, fan pages and pages that clearly belong to a different entity.